**Q: I was browsing anthropics/oncall-kit on GitHub and found a file called INC-2021.md that reads like a real outage chat. Is that a leaked Anthropic incident?**

No, it is invented. The On-Call Kit repository keeps fictional incident threads as test fixtures under `test-fixtures/corpus/threads/`, and INC-2021.md says so in its title: "FICTIONAL — test fixture". The thread, dated 2026-05-08, imitates an incident-channel conversation. An alerts bot reports `runner-capacity` firing, and a responder named Priya Shah first guesses cloud quota, then rules it out because the quota dashboard is green. She checks autoscaler logs, node status, and node image and driver versions. Her root cause reads "autoscaler stuck; agents not joining after cloud API errors." She restarts the autoscaler and resolves the incident at +39m, with metrics back to baseline.